**Can a Claude tool's schema and its implementation live in one object in TypeScript? And is returning plain text from it okay?**

Yes to both. The beta helper `betaZodTool` in the Anthropic TypeScript SDK combines `name`, `description`, a Zod `inputSchema` and a `run` function. `run` receives the input, and a returned string serves as the tool's result.

```typescript
import { betaZodTool } from "@anthropic-ai/sdk/helpers/beta/zod";
import { z } from "zod";

const anthropic = new Anthropic();

const weatherTool = betaZodTool({
  name: "get_weather",
  description: "Get the current weather in a given location",
  inputSchema: z.object({ location: z.string() }),
  run: (input) => `The weather in ${input.location} is foggy and 60°F`
});

const finalMessage = await anthropic.beta.messages.toolRunner({
  model: "claude-opus-5-6",
  max_tokens: 1000,
  messages: [{ role: "user", content: "How's the weather in San Francisco?" }],
  tools: [weatherTool]
});
```

The finished object goes in the `tools` array of `anthropic.beta.messages.toolRunner()`, which runs it.